**Our shared client adds the interleaved thinking beta to every outgoing request. A reviewer says it will break calls to models that can't use it. Is that right?**

Not on these five platforms: the Claude API, Amazon Bedrock (`bedrock-mantle`), Claude Platform on AWS, Claude Models on Google Cloud (Anthropic managed), and Claude Models on Google Cloud (Google managed). Each accepts `interleaved-thinking-2025-05-14` on any model and ignores it where it has no effect.

The beta lets extended thinking (thinking type `"enabled"` with `budget_tokens`) continue between tool calls. It works on Claude Opus 4.5, for example, and is dropped harmlessly on Claude Opus 4.6 or on a model that rejects `"enabled"`. Being accepted doesn't mean it is active: Opus 4.6 interleaves only with adaptive thinking.